**Exact tool names in the Super.com integration for Claude?**

Super.com's listing in the Claude marketplace names four tools:

- `get_rates_for_hotel`
- `get_lowest_price_for_hotel`
- `get_rates_for_city`
- `get_experiences_for_city`

Two of the names end in `_for_hotel` and two end in `_for_city`. The listing describes the Super.com integration as a way to find hotel deals on Super.com inside Claude, either by asking for the cheapest room at a specific hotel or by comparing prices across a whole city. It gives the four tools by name only, without parameters or individual descriptions.